Anthropic might never read a response file under `review-responses/` if the workspace that it concerns is moved to another bucket, or taken off its bucket, too early. To avoid that outcome, answer every case still open for the workspace and hold the storage change until those cases have closed. The cases are Safety Cases, and the rule covers any workspace using customer-owned storage, the bucket in your own cloud account, in the Enterprise Frontier Safeguards (EFS) beta.